A device company's clinical lead suspects the planned enrollment may need to change once early results arrive, and she also wants a way to notice if the trial has little chance of success. Section 9.4.6, Planned Interim Analyses, of the FDA clinical protocol template in the clinical-trial-protocol skill of Anthropic's anthropics/healthcare repository tells her what to write in advance.

The protocol should pre-specify, to the extent possible, the criteria that would prompt an interim review of safety and efficacy data and of trial futility. If the interim analyses could result in an adjusted sample size, the protocol should also discuss the statistical algorithm to be used when evaluating results. She asks her statistician to write out that algorithm and drafts the review criteria for safety, efficacy and futility before enrollment begins.